**Q: A founder friend mentioned that Anthropic's webinar series for startups had a session with "AGI" in the title, and I never caught the details. What was it called, and what date was it set for?**

The title is "Building an AGI-Pilled Company," and the Claude Startup Webinars series listed it for December 10, 2026. In the series listing it came after the November 9, 2026 webinar, "Evals for AI Agents: How to Get the Most Out of Every New Model." Claude Startup Webinars are live sessions held once a month for Claude Startups members, where the Anthropic team and partners give a short presentation and then take live Q&A.